Curators at a museum draft exhibit labels in claude.ai through their organization's Claude Enterprise plan, copying object records by hand from a collections database. The museum's developer has exposed that database through a Model Context Protocol (MCP) server on the internal network and had started designing a custom web app just to bring Claude and the records together.

The curators already work in claude.ai, so MCP tunnels in Claude Enterprise match the need. An MCP tunnel gives Claude a path to a private MCP server, and the Claude Enterprise version is intended for an organization's members who work in claude.ai. To get access, the museum asks its Anthropic account team.

The Claude Platform version, in research preview, is for apps and agents built with the Messages API or Managed Agents. If the developer builds such an app later, it will need its own access and its own tunnel.